`unix:` selectors on a SPIRE registration entry determine which user or process can fetch a test token on a virtual machine or bare-metal host. The SPIFFE Workload API attests whichever process calls it, so `spire-agent api fetch jwt` must run as the matching user or process when you verify federation with the Claude API. Kubernetes entries follow the same logic: run the command in a pod that satisfies the entry's selectors and has the agent socket mounted, for example through `kubectl exec`. An unattested host shell gets `no identity issued`, the most common failure at this step.